"How to prepare for AI-driven code modernization projects" is an Anthropic article by Jonah Ezekiel and Lexie Tonelli, dated September 23, 2026. It uses the word "certificate" for the set of conditions that every modernization change must meet. The contents depend on the target, but the article lists conditions that a certificate usually draws from. Four of them concern tests and benchmarks: the original test suite passes, Claude-authored tests written during the modernization all pass, test coverage meets an agreed threshold, and performance benchmarks stay within an agreed bound.